**Where do I put background notes about a document if I don't want them showing up as cited passages in Claude's answer?**

Put them in the `context` field of the `document` block. With citations in the Claude Messages API, a custom content document (one where you supply the citable text blocks yourself) can include `title` and `context` at the same level as `source` and `citations`. Whatever you write in `context` describes the document but is not cited from. In Python:

```python
{
    "type": "document",
    "source": {
        "type": "content",
        "content": [{"type": "text", "text": "First chunk"}],
    },
    "title": "Document Title",
    "context": "This is a trustworthy document.",
    "citations": {"enabled": True},
}
```

Had the note been added as another text block inside `source`, it would be a citable chunk.